**Refreshing an out-of-date Claude share**

*Shared a Claude chat, added more messages, and the shared version is missing them. Fix?*

Unshare the chat, then share it again. A shared Claude chat is a snapshot of the messages sent before you shared, and anything added later remains private by default. Repeating the share after unsharing updates the snapshot so that it contains the new messages.

To unshare, open the "Share" menu, click the visibility dropdown, and switch the chat from "Public" to "Private". Then use the "Share" button in the chat's upper right corner and the "Share" button in the pop-out to share it anew.